**Three-dot menu of a connect token in claude.ai**

The three-dot menu of an MCP tunnel connect token holds **Revoke**, the action that retires it. In Claude Enterprise, an Owner (either Owner or Primary Owner) performs this on the tunnel's page, reached from **Organization settings > Tunnels** in claude.ai. The Owner identifies the old token by its partial **Token** value. Make the request only after every install of the tunnel has stopped using that token, because any install still on it disconnects.